On a fresh laptop, Felix wires up the history panel of his recipe-planning agent and points it at a brand-new project folder. There is nothing to show, and he suspects that his code is broken.

The cause is simpler: no conversation has happened in that folder yet. The session management functions of the Claude Agent SDK (Python, `claude-agent-sdk` v0.1.51 or later) read transcripts that `query()` or the Claude Code CLI has already written. Earlier conversations must exist before anything can be listed or browsed. Felix runs a short one first and lists afterward:

```python
from claude_agent_sdk import ClaudeAgentOptions, list_sessions, query

PROJECT_DIR = "/home/felix/recipe-agent"

async def seed():
    opts = ClaudeAgentOptions(model="claude-haiku-5-5", cwd=PROJECT_DIR,
                              max_turns=1, allowed_tools=[])
    async for msg in query(prompt="Suggest a soup.", options=opts):
        pass
    print(list_sessions(directory=PROJECT_DIR))
```

After that `query()` call, the project has a transcript for his panel to display.